The author of a greenhouse sensor-report writer has four IDs on a notepad and an identity token file on disk. She wants a short Python script that names all of them in code and reaches Claude without a stored key.

In the Anthropic Python SDK, explicit Workload Identity Federation credentials go in the `credentials` argument. `IdentityTokenFile` points at the JWT from her identity provider, and the SDK exchanges that JWT for a short-lived Anthropic token.

```python
from anthropic import Anthropic, WorkloadIdentityCredentials, IdentityTokenFile

client = Anthropic(
    credentials=WorkloadIdentityCredentials(
        identity_token_provider=IdentityTokenFile(
            "/var/run/secrets/anthropic.com/token"
        ),
        federation_rule_id="fdrl_...",
        organization_id="00000000-0000-0000-0000-000000000000",
        service_account_id="svac_...",
        workspace_id="wrkspc_...",
    ),
)

message = client.messages.create(
    model="claude-opus-5-6",
    max_tokens=1024,
    messages=[{"role": "user", "content": "Hello, Claude"}],
)
```

The call to `claude-opus-5-6` is an ordinary Messages request with no API key. Once the script becomes a production workload, the recommended pattern is a client built with no arguments and configured through environment variables.